The Claude Security GitHub Action, which scans code for vulnerabilities, changes the runner it executes on and trusts earlier runs of its own workflow. For those two reasons, Anthropic's rules say that unrelated steps and jobs belong in another workflow. The same rule covers checkouts: every `actions/checkout` step should be given this setting.

```yaml
persist-credentials: false
```